Before a budget meeting, Dana, the administrator of her company's Claude organization, needs one total for spend since September 1, 2026. She would like to get it from a terminal without writing a program.

The Claude API's Get Cost By Dimension endpoint, currently in beta, reports cost in USD across a date range. A minimal request needs only a start time:

```bash
curl -G https://api.anthropic.com/v1/organizations/analytics/cost \
    -H 'anthropic-version: 2026-10-21' \
    -H 'anthropic-beta: analytics-usage-cost-2026-08-24' \
    -H "Authorization: Bearer $ANTHROPIC_API_KEY" \
    -d 'starting_at=2026-09-01T00:00:00Z'
```

`starting_at` is the inclusive start of the range, as a timezone-aware RFC 3339 timestamp. Because the request has no `group_by[]` and no `time_bucket_width`, a single row aggregates the whole range. The key in `$ANTHROPIC_API_KEY` must be an API key with the `read:analytics` scope or an Admin API key. Organizations with HIPAA readiness enabled get a 400 error, since the endpoint is not available to them.